A field service app runs equipment diagnostics on a technician's tablet, often over a weak connection. Sometimes the diagnostic finishes but the upload of its outcome to the agent fails. The developer avoided retries for fear of reporting twice, and now the agent waits on diagnostics that ended long ago.

Retrying is the right move in a Claude Managed Agents session (beta, header `managed-agents-2026-04-01`) with async tools, where the agent keeps working while tool calls run. If the request that carries a `user.custom_tool_result` event fails with a network error, a 429, or a 5xx status, the client should send the result again.

Two behaviors support this. The call keeps waiting until it has a result, so giving up leaves it open. A second result has no effect on the call, so resending is harmless even if the first request got through.